**A default-model variable that seems to have no effect**

If the Default option in Claude Code behaves as though your default-model variable were unset, start with its value, because `haiku`, `opusplan`, `inherit` and `default` are all ignored. Next, find out whether your account lacks access to the model, whether organization restrictions exclude it, or whether `enforceAvailableModels` is turned on. Any one of these makes Claude Code disregard `ANTHROPIC_DEFAULT_MODEL` (v2.1.236 or later). The aliases `opus` and `sonnet` have an exception: where version 5.6 is excluded by the organization, the newest allowed version can be used.